**Comparison: assignees, collaborators and comments in the Zoom Tasks API**

Three kinds of resource sit beneath a task in the Zoom Tasks API: assignees, collaborators and comments. The endpoint inventory in the partner-built Zoom plugin (part of Anthropic's knowledge-work-plugins repository) nests all three under `/tasks/items/{taskId}`. The table gives each path with its operation IDs.

| Resource | Path for GET and POST | GET | POST |
|---|---|---|---|
| Assignees | `/tasks/items/{taskId}/assignees` | `GetAssigneesOfATask` | `addTasksAssignees` |
| Collaborators | `/tasks/items/{taskId}/collaborators` | `Getcollaboratorsofatask` | `addTasksCollaborators` |
| Comments | `/tasks/items/{taskId}/comments` | `GetAV1TasksComment` | `addComment` |

| Resource | DELETE path | Operation ID |
|---|---|---|
| Assignee | `/tasks/items/{taskId}/assignees/{userId}` | `removeTaskAssignee` |
| Collaborator | `/tasks/items/{taskId}/collaborators/{userId}` | `removeTaskCollaborator` |
| Comment | `/tasks/items/{taskId}/comments/{commentId}` | `DeleteTaskComment` |

**What they share.** Each resource has exactly three operations. GET retrieves the task's assignees, collaborators or comments, POST adds to them, and DELETE removes one item. None of the three has an update operation in the inventory. The single update listed is `PATCH /tasks/items/{taskId}`, and it applies to the task itself.

**Where they differ.** Removing an assignee or a collaborator takes a `{userId}` as the last path segment, whereas deleting a comment takes a `{commentId}`. The POST summaries also differ in number: "Add assignees to a task" and "Add collaborators to a task" are plural, while "Add a comment to task" is singular.

Capitalisation of the operation IDs is uneven. `GetAssigneesOfATask` capitalises each word, `Getcollaboratorsofatask` capitalises only the first letter, and `addComment` begins in lower case, so each ID has to be copied as written.